**If I ask Claude for an interactive anatomy tool, won't I just get a wall of code in the chat that I have to run somewhere else?**

Typically not. Claude usually builds a request like that as an artifact, and it does so automatically. An artifact is a standalone, interactive output that Claude creates in its own window next to your conversation. Your anatomy explorer shows up there already rendered and ready to use, so you can try it straight away while the chat stays alongside it. You can then keep talking to Claude in the same conversation to refine the tool or add to it.